**What does Pendo actually make, and what is this Novus thing I keep seeing mentioned alongside Claude?**

Pendo is a medium-sized software company based in North America. It provides product analytics and AI tools that help companies understand how users behave and then act on that understanding to drive product adoption. Novus is a product Pendo built that detects usability issues in customer applications and fixes them. Novus runs on Claude Managed Agents, which Anthropic describes as a suite of composable APIs for building and deploying cloud-hosted agents at scale. Anthropic's customer Q&A with Zain Lakhani, Pendo's Chief AI Officer, covers how Managed Agents powers Novus.